At a bike-share operator, the PHP code that asks Claude to summarize damage reports pastes a random identifier into each call by hand, and new call sites keep forgetting it. The Anthropic PHP SDK can stamp that identifier in one place with middleware, meaning code that runs around every HTTP request the client sends.

The class implements `Anthropic\Middleware`. Its `handle()` method adds an `x-trace-id` header and passes the changed request to `$next`, the closure that runs the rest of the chain and sends the request.

```php
use Anthropic\Middleware;
use Psr\Http\Message\RequestInterface;
use Psr\Http\Message\ResponseInterface;

final class TracingMiddleware implements Middleware
{
    public function handle(RequestInterface $request, \Closure $next): ResponseInterface
    {
        return $next($request->withHeader('x-trace-id', bin2hex(random_bytes(8))));
    }
}

$client = new Client(requestOptions: ['middleware' => [new TracingMiddleware()]]);
```

Once the instance is registered on the client, call sites need no header code. Middleware runs once for each HTTP attempt, so a retried request gets a newly generated value.